At a logistics company, analysts use Claude inside Excel, the sales team uses it inside PowerPoint and Outlook, and managers let it open company files through a connector. The systems administrator dreads keeping a separate set of restrictions in step for each of these places.

He needs only one. In Claude Enterprise, a single list of blocked Microsoft Purview sensitivity labels covers both the Microsoft 365 connector and the Claude add-ins for each Office app: Claude for Excel, PowerPoint, Word, and Outlook. An Owner builds the list by connecting the company's Microsoft Entra tenant in Organization settings and picking the labels, and Claude then won't act on files and email that have them in any of those places. One caution from Anthropic applies: blocking depends on the labels Microsoft reports and doesn't cover all files or surfaces.